**Annotated timeline: agent-building changes on Claude Platform, May 18 to 28, 2026**

Three release dates in this period brought changes for people building or running agents, each in a different product.

**May 18: web search tool.** The tool began returning richer SEC filing data. Developers of financial research agents, earnings analysis tools, and due-diligence workflows can more easily base their results on primary sources, with citations.

**May 19: Claude Managed Agents.** Two changes affected how a live session handles tools.

First, the MCP server and tool configurations tied to an active session became updatable. An agent's tool setup can therefore be adjusted while its session is underway.

Second, oversized tool results gained automatic handling. When output from `agent_toolset` or an MCP tool exceeds 100k characters, roughly 25k tokens, the platform writes it to a file in the sandbox. What the model sees is a shortened preview and the path to the file, where the complete output is available for it to read.

**May 28: Claude Code.** Alongside the Claude Opus 4.8 launch, Claude Code received three updates:

- Workflows, in research preview, let you define and run multistep agentic plans.
- Auto mode expanded to more users for long-running tasks.
- Fast mode on Claude Opus 4.8 became the default for Max plan users.

To match each change to its product: SEC filing data belongs to the web search tool, session reconfiguration and output spilling belong to Claude Managed Agents, and Workflows and Auto mode belong to Claude Code.